**New to this. I want to upload a pile of PDFs and images, process them in bulk, and get answers that cite the documents. Can Claude do that through my Google Cloud project?**

The pieces for that job are supported on Claude Models on Google Cloud (Anthropic managed), which is the Claude API run by Anthropic and reached through your project. It offers the Files API, PDF support, vision (images), batch processing and citations.

Other supported features you may want are search results, token counting, multilingual support, data residency, SDK middleware, and Agent Skills in both custom and pre-built forms. OpenTelemetry is available as well, with API tracing and SDK tracing. Look under **Availability** on each feature's page to see which models support it.